Giving an agent GitHub's MCP tools in Claude Managed Agents (beta) involves two entries that share one string. One entry says where the server lives; the other adds that server's toolset to the agent's tools. In Python, as arguments to `client.beta.agents.create`:

```python
mcp_servers=[{
    "type": "url",
    "name": "github",
    "url": "https://api.githubcopilot.com/mcp/",
}],
tools=[
    {"type": "mcp_toolset", "mcp_server_name": "github"},
],
```

The shared string is `github`. It appears as the server's `name` under `mcp_servers` and again as `mcp_server_name` on the `mcp_toolset` entry.